To avoid being prompted for brand standards on every run of a command such as `/brand-review` or `/draft-content`, a team can record them once. Brand voice, style guide and target personas are the items to configure, and the commands then apply them automatically for personalized output. In Anthropic's Marketing plugin, the place for this configuration is a local settings file.